**I'm new to this story. Was interest in the IRC's Claude dashboards limited to the health staff in Burkina Faso, or did other teams want them too?**

Others wanted them. Anthropic's customer story on the International Rescue Committee (IRC) reports two signs of spread from the Claude Enterprise health dashboard pilot in Burkina Faso. First, the nutrition and economic recovery teams asked for the same approach to visualization. Second, the regional measurement advisor was planning to deploy dashboards to other countries in West and Central Africa. The story describes these as a request and a plan, not as completed rollouts. The approach they were interested in is an offline HTML dashboard into which staff load facility Excel files locally.